One evaluation script at a freight brokerage compares `claude-opus-5-6` with `claude-sonnet-4-6` on tricky load-matching questions. The developer wants each model to reason before it answers, and wonders whether a single request body suits both.

Through Anthropic's OpenAI SDK compatibility layer, which serves OpenAI-style calls on the Claude API, the setup for thinking depends on the model. Claude 5 and later models and Claude Mythos Preview have thinking on by default, so the request for `claude-opus-5-6` leaves the `thinking` field out. Other models, Claude Sonnet 4.6 among them, need `thinking` set to `{"type": "enabled", "budget_tokens": N}`. The number `N` must be 1,024 or more, and it must be smaller than `max_tokens` or `max_completion_tokens`, whichever the request sets. With `max_completion_tokens` at 3,000, a budget of 2,000 is valid, while 500 and 3,000 are not. The script therefore branches on the model name.